Where does the cache breakpoint go when a Claude API request ends with a one-turn reminder? It goes on the preceding user turn, because the reminder cannot be cached and the API rejects `cache_control` on it with a 400.

```json
{"role": "user", "content": [{"type": "tool_result", ..., "cache_control": {"type": "ephemeral"}}]},
{"role": "system", "content": "Check units.", "clear_at": "next_user_message"}
```

Once its turn has passed, the reminder is cleared: it adds zero input tokens while remaining in the transcript and in the prefix. This behavior comes from `clear_at: "next_user_message"` on a system message, under the beta `mid-conversation-system-clear-at-2026-08-21`.